# Awareness, Lead Generation and Event Campaigns: How Their Metrics Compare

The campaign-plan skill in Anthropic's marketing plugin (`anthropics/knowledge-work-plugins`) sorts success metrics by campaign type. It covers five types: awareness, lead generation, product launch, retention/engagement, and event/webinar. Three of them are compared here.

| Awareness | Lead generation | Event/webinar |
|---|---|---|
| Reach/impressions | Total leads | Registrations |
| Brand mention volume | Marketing qualified leads (MQLs) | Attendance rate |
| Share of voice | Cost per lead (CPL) | Engagement during event |
| Direct traffic | Lead-to-MQL conversion rate | Post-event conversions |
| Social follower growth | Pipeline influenced | Content repurposing reach |

Awareness metrics describe visibility. Reach or impressions tell how many people saw the campaign, and brand mention volume captures the increase in brand conversations. Share of voice sets your mentions against those of competitors. Direct traffic means people coming to your site unprompted, and social follower growth reflects audience building.

Lead generation metrics deal with contacts and their value. Total leads is the volume of new contacts, while MQLs are the leads that meet a quality threshold. CPL expresses the efficiency of spend, the lead-to-MQL conversion rate indicates the quality of the leads generated, and pipeline influenced is the revenue opportunity created.

Event and webinar metrics follow the life of the event. Registrations show the interest generated, and attendance rate is the conversion from registration. Engagement during the event means questions, polls and chat activity. Afterward, post-event conversions count leads or pipeline from attendees, and content repurposing reach measures the downstream audience from recordings.

Pipeline appears in two columns. Lead generation tracks it as a metric of its own, and the event list includes it within post-event conversions.